# Sequencing guide: what waits and what doesn't after a connect token leak

Order matters at several points when a connect token for a Claude Enterprise MCP tunnel leaks. A connect token is the token that a cluster or host uses to connect to the tunnel. This guide assumes that only this kind of token is exposed, and that the tunnel isn't a research preview tunnel.

**The base order.** The Owner revokes the token, the Owner and the engineer who runs the tunnel stack check the certificates and tokens, and then new connect tokens are deployed. That final step exists only for connect token leaks.

**Open connections don't hold you up.** Once the revoke goes through, proceed to the check without waiting for the token's open connections to end.

**Repeated failure ends this path.** A revoke that fails twice means leaving these steps for the response to a compromised MCP tunnel.

**Findings are ranked.** The Owner compares the engineer's list of expected certificate authorities (CAs) with **Certificates** on the tunnel's page, checks each token and follows only the first case that fits. An unknown certificate or token is first in line. Finding that your own CA was revoked is second, so when both are true, the unknown item decides the next move.

**Tokens come before the CA repair.** Suppose nothing is unknown but your CA was revoked. Calls fail until the CA is replaced, yet because a connect token leaked, the Owner first has new connect tokens deployed. After that, the Owner asks the engineer to follow the "If the CA was revoked" procedure. For a leak with no connect token involved, the Owner goes straight to that request.